Claude Opus 5.6, model ID `claude-opus-5-6`, is the Claude Platform model aimed at complex projects, specifically long-running agentic coding and knowledge work. Anthropic recommends it as the starting point for most workloads when a developer is unsure which model to pick. Its price is $4 per input MTok and $20 per output MTok, where MTok means one million tokens.